**Q: Where do I tell Anthropic about my app for App Attest? We've got a handful of bundle IDs, so do I have to repeat this for each one?**

You register it by creating an app integration in the Claude Console, and one integration accepts up to 32 bundle IDs. Open the App integrations page at `platform.claude.com/keys/app-integrations` and click **Create app integration**. Enter a name, then choose from the **Workspace** dropdown the workspace that should be billed for the app's usage. Add your Apple Developer Team ID and one or more bundle IDs, and click **Create app integration** to finish. Setup requires the admin role in your organization. The iOS or macOS app itself uses App Attest through the Claude for Foundation Models Swift package (beta, OS 27 betas).